B12 Website Generator, a plugin in the Claude marketplace that builds websites using AI, shows a single entry under the Tools heading of its listing. That tool is named `generate_website`. No other tool appears in the list for this plugin, which is powered by B12 and is described as generating, designing, coding and writing copy for a website.